A freelancer takes over a yoga studio's booking bot and finds two model IDs in its environment file. She needs to know whether they can stay before she quotes the job.

```
claude-sonnet-4-20250514
claude-opus-4-20250514
```

Neither can. The first is Claude Sonnet 4 and the second is Claude Opus 4, and both were retired on June 15, 2026. From then on, all requests to these models on the Claude API returned an error, so retrying or reshaping a request would not revive the bot.

Anthropic named a recommended upgrade for each. Claude Sonnet 4.6 was the replacement for Claude Sonnet 4, and Claude Opus 4.8 was the replacement for Claude Opus 4. Her quote should include moving the class-schedule replies that used the Sonnet ID to Claude Sonnet 4.6, and the calls that used the Opus ID to Claude Opus 4.8.